**One of my professors keeps returning to the same pet topics. I assume I have to record that somewhere myself before cold-call-prep will account for it. Correct?**

Correct. The `cold-call-prep` skill in the Law Student plugin of Anthropic's claude-for-legal repository says that it does not predict jurisdiction-specific niche questions. If a professor has known "hobby horses", meaning favorite topics they return to, you can capture them in the class notes in the plugin's configuration file:

```
~/.claude/plugins/config/claude-for-legal/law-student/CLAUDE.md
```

That file also holds your current classes, professors and learning style, and Claude is told to load it when the skill runs. With those notes in place, the skill can weight its predicted questions accordingly. Otherwise, it works from general patterns.